**Q: My understanding is that calling rmcp's `serve` in a Rust MCP client gets me whatever the latest protocol offers. Is there any reason to use something else?**

That understanding is mistaken. On its own, rmcp's `serve` method performs only the legacy Model Context Protocol `initialize` handshake, and under that handshake a server cannot offer the features of the `2026-07-28` revision. One such feature is a tool `outputSchema` (the JSON Schema for a tool's structured result) whose root is an array.

To reach those features, connect with `serve_with_lifecycle` and `ClientLifecycleMode::Auto`:

```rust
let session = config
    .serve_with_lifecycle(
        process,
        ClientLifecycleMode::Auto {
            preferred_versions: vec![ProtocolVersion::V_2026_07_28],
            legacy_version: Some(ProtocolVersion::V_2025_11_25),
        },
    )
    .await?;
```

`Auto` probes `server/discover` for `2026-07-28` and keeps the `2025-11-25` `initialize` handshake as a fallback.